Each file in the old language should yield exactly one file in the new language, and departing from that ratio requires a written rule in the migration's rulebook. The person setting up the migration supplies a pair of path patterns, one for source files and one for target files, and also fills blanks for naming modules or packages and for naming test files. All of these entries belong to the naming and output path rules of `templates/RULEBOOK.md` in the Claude Code Migration Kit.